**Q: I ask my judge model to "rate this 1-10" and nearly everything comes back as a 6. What am I doing wrong?**

The likely cause is that you are requesting only a number. Claude Academy's course on Claude with Google Cloud's Vertex AI advises asking a model grader, the AI model that scores outputs in a prompt evaluation, for more than a score. Request strengths, weaknesses and reasoning alongside the numerical rating. Doing so keeps the grader from defaulting to middling scores like 6 and forces a more thoughtful evaluation. In the course's example, the grading prompt asks for 1-3 key strengths, 1-3 key areas for improvement, a concise explanation of the assessment, and a score between 1 and 10, all in one JSON object.